At a software startup, Kwame handles staff matters as HR counsel, a colleague advises the product team, and an outside patent agent works on inventions. Kwame has been asked which of Anthropic's legal plugins suits each of them.

The plugins come from Claude for Legal, in the repository anthropics/claude-for-legal, whose QUICKSTART.md pairs each role with a plugin and a first command. Employment lawyers and HR counsel such as Kwame install `employment-legal` and begin with `/employment-legal:wage-hour-qa`. Product counsel install `product-legal` and begin with `/product-legal:is-this-a-problem`. IP lawyers and patent agents install `ip-legal` and begin with `/ip-legal:clearance`.

Kwame's own install command in Claude Code is:

```
/plugin install employment-legal@claude-for-legal
```

Setup comes before any other command, so after restarting Claude Code he runs `/employment-legal:cold-start-interview`.